**Q: I'm brand new to Claude. Can it actually change a Google spreadsheet or slide deck for me, or does it only look at things?**

It can make changes. Claude's Google Workspace connectors, which link Claude to Google's services, can be used to edit Google Docs, Google Sheets, and Google Slides live. That covers all three file types: a document, a spreadsheet, or a presentation. The Claude support article "Use Google Workspace connectors" explains live editing, at https://support.claude.com/en/articles/10166901-use-google-workspace-connectors. That article also holds the setup steps meant for a Google Workspace admin. If your goal is just to find and read files, the Google Drive connector lets Claude search and read your Drive files.